**Briefing: how latency figures in Anthropic's advice on commerce agents**

*Basis.* Ali Shazal and Matthew Koen published "A guide to the anatomy of effective commerce agents" on September 2, 2026, drawing on a year of work with teams building shopping and merchant agents on Claude.

*Main finding.* Latency matters in commerce, and consumer surfaces are the least forgiving. Even so, the authors reported that on agentic surfaces the quality of the outcome was what consistently moved retention, engagement and cart size. A relevant answer and a completed task counted for more than marginal latency gains. Their advice is therefore to work on two fronts without spending intelligence: minimize end-to-end latency through good engineering, and lower perceived latency, since time spent watching an agent work reads as progress.

*First measure.* Task completion latency is time to last token plus tool processing, summed over all model turns. Three levers follow: fewer turns, faster tools and faster tokens, the last by choosing the model and its configuration through a sweep of the eval suite. The levers sometimes compete, so the target is the sum and not any single term.

*Second measure.* Perceived latency is the time a user feels until the screen does something. The guide calls it especially critical in consumer-facing use cases, where any transaction friction affects checkout rates and revenue.

*Consequence for model choice.* One place the levers compete is model intelligence. According to the guide, smarter models plan and issue tool calls more efficiently, finishing in fewer turns, and that often outweighs their slower tokens. When queries skew complex, or production shows more than about five turns per task, the smarter model is frequently the faster one. The answer depends on a team's traffic, so the guide says to choose by sweep.